**Adding a workspace member and listing members from Rust**

To see who belongs to a workspace, Rust code sends `GET /v1/organizations/workspaces/{workspace_id}/members` and gets `Page<WorkspaceMember>`. Bringing a new member into that workspace is a `POST` to the identical path, and the result is one `WorkspaceMember`. With the Anthropic Rust SDK, listing is `list(MemberListParams)` and adding is `add(MemberAddParams)`, and both methods belong to `client.organization().workspaces().members()`.

```rust
// MemberListParams -> Page<WorkspaceMember>
client.organization().workspaces().members().list(list_params).await
// MemberAddParams -> WorkspaceMember
client.organization().workspaces().members().add(add_params).await
```